Agent Skills, the open standard that gives agents specialized knowledge and workflows, was donated by Anthropic to the Agentic AI Foundation under the Linux Foundation. In announcing the donation on Oct 22, 2026, Anthropic stated: "A skill you write for one agent isn't tied to one vendor." A skill, in this standard, is a folder with a SKILL.md file that teaches an agent a task.